# How to Point `ant` at Claude Platform on AWS

These steps configure Anthropic's `ant` CLI to send its requests to Claude Platform on AWS. You need `ant` 1.42.0 or later, and a newer version than that for `ant apply`.

**1. Remove credentials that rank higher.** `ant` takes the first credential it finds, and several outrank the AWS settings.

```sh
unset ANTHROPIC_API_KEY ANTHROPIC_AUTH_TOKEN ANTHROPIC_PROFILE
unset ANTHROPIC_GOOGLE_CLOUD_PROJECT ANTHROPIC_GOOGLE_CLOUD_WORKSPACE_ID ANTHROPIC_GOOGLE_CLOUD_LOCATION
```

Workload Identity Federation variables must also be absent, and `--profile` must stay off the command line.

**2. Name the region and workspace.**

```sh
export AWS_REGION="<your region>"
export ANTHROPIC_AWS_WORKSPACE_ID="<your workspace ID>"
```

The flags `--aws-region` and `--aws-workspace-id` are the alternative. `AWS_REGION` by itself does not select AWS; the workspace ID, the `--aws-region` flag or an AWS API key does.

**3. Pick a credential.** By default, every command, `ant apply` among them, reaches the AWS gateway with a SigV4 signature made from what the AWS default credential chain finds, whether `AWS_PROFILE`, SSO, environment keys or a role. If you prefer an API key generated in the AWS Console, put it in `ANTHROPIC_AWS_API_KEY` or pipe it to `--aws-api-key-stdin`.

**4. Confirm.** Run `ant auth status` and check that AWS is the active credential.

**5. Know what behaves differently here.** `ant auth login` does not apply. `--base-url` and `ANTHROPIC_BASE_URL` go unused, and the gateway URL is overridden with `--aws-base-url` or `ANTHROPIC_AWS_BASE_URL`. `ant beta:worker` does not read the AWS settings.